To judge whether a model reference is valid, Claude needs an up-to-date list of allowed models, and the models overview page at https://platform.claude.com/docs/en/about-claude/models/overview.md supplies it. Fetching that page comes first, before any model reference in a pull request is checked, under the instructions of `model-check`, the model-validation command in the anthropics/claude-cookbooks GitHub repository.